Anthropic's Enterprise AI Transformation Guide sets out a vision of how an enterprise could look six months on. In it, engineers ship features 5x faster with AI pair programmers that understand the entire codebase. Customer service teams resolve complex issues in minutes instead of days, using AI agents that learn from every interaction. Financial analysts run sophisticated models that once required teams of quantitative experts. The guide frames these as possibilities, not as measured results.